**Telling a Managed Agents agent what to do after a rejection**

Rejecting a paused tool call in Claude Managed Agents can also redirect the agent. A reason or an alternative can travel with the refusal, and it reaches the agent as the rejected call's tool result, which gives the agent something to act on when changing course. The field that carries this text is `deny_message`. It is optional, and it goes on a `user.tool_confirmation` event whose `result` is `"deny"`:

```json
{
  "type": "user.tool_confirmation",
  "tool_use_id": "sevt_def456",
  "result": "deny",
  "deny_message": "Read .env.example instead"
}
```